The stop reason `tool_use` marked Claude's first response to a cancellation request in the sample output of the Claude Cookbook customer service agent recipe (published April 3, 2024; Python `anthropic` SDK; model set to `claude-opus-5-5`). The response content had two blocks. A text block came first, followed by a `tool_use` block with an `id` of `toolu_01W3ZkP2QCrjHf5bKM6wvT2s`, a `name` of `cancel_order` and an `input` of `{'order_id': 'O1'}`. The recipe's code reads that block like this:

```python
while response.stop_reason == "tool_use":
    tool_use = next(block for block in response.content if block.type == "tool_use")
    tool_name = tool_use.name
    tool_input = tool_use.input
```